`session_id` and `thread_id` are the two path parameters of Get Session Thread, the beta Claude API endpoint that fetches a single thread of a Managed Agents session. Both are strings. The `session_id` value fills the segment after `/v1/sessions/`, and the `thread_id` value fills the segment after `/threads/`:

```
GET /v1/sessions/{session_id}/threads/{thread_id}
```